**A payment call while the approval request is still open**

Claude requests a manager's approval through a slow tool, continues with other work, and calls the payment tool before any answer exists. Nothing about that sequence is ruled out when the application uses async tools on the Claude Messages API, which let Claude proceed while a call runs. The requirement belongs in the developer's own code, the primary protection for payments, refunds and deploys. Trusting Claude to read the approval result correctly and wait is not a safe substitute.